**I ran `claude self-hosted-agent-proxy doctor`, and the `API:` line says `refused to trade the agent proxy key` with a whole string of possible causes. Which one is mine?**

Look for the words `deleted or different environment:` in that line and go by the reason that comes after them. The text before that point lists several causes, so it doesn't identify what happened to your self-hosted Agent Proxy. Choose the fix from the reason at the end. For example, when the reason is a revoked key or token, or an unrecognized key, replace the Agent Proxy key and then restart the proxy.